Claude Code's own classifier requests, which review actions in auto mode, affect usage differently depending on the account. They count toward token usage on Enterprise plans. They also count on accounts that use the Claude API, Claude Platform on AWS, Amazon Bedrock, Google Cloud's Agent Platform, or Microsoft Foundry. On Pro, Max, Ultra, and Team plans, some of these requests can count toward usage limits, and updating to the latest version of Claude Code can reduce that.